**Which version of the Zoom Meeting SDK for Android was the Zoom plugin's Android guidance written against?**

The Zoom plugin, a partner-built Claude plugin in the anthropics/knowledge-work-plugins repository under `partner-built/zoom-plugin`, has a Meeting SDK skill with an Android versioning and compatibility reference. That reference records the observed local SDK package as `v6.7.5.37500`. For documentation, its baseline is the Meeting SDK Android docs tree that was current when it was crawled. Both are observations from that point in time, so `v6.7.5.37500` is the package that the plugin's authors had locally, and the docs baseline is a snapshot taken on that crawl.